Procurement at a medical billing software vendor hands a developer a checklist with questions about activity records, encryption keys, data retention and healthcare agreements. He has to mark what the company's Claude setup offers.

The company uses Claude Models on Google Cloud (Anthropic managed), which is the Claude API operated by Anthropic and accessed through a Google Cloud project. Six compliance and data-handling features are available there. The Compliance API setting lives in the Claude Console, and the Activity Feed is reached through the API. The Safety Cases API is available in beta. Customer-managed encryption keys (CMEK) work with Google Cloud KMS keys. Zero data retention (ZDR) is available on request, and HIPAA readiness is available as well.

One interaction belongs on his checklist: enabling HIPAA readiness in the Claude Console requires an organization without a ZDR arrangement, plus active negotiated pricing and the `roles/claude.admin` role.